Raw footage at a video-editing studio sits on a workstation next to the editors, and the agent's file tools have to act on it there. The developer has begun sketching a custom loop that executes each tool call and posts the result back.

Claude Managed Agents (beta) already has this piece. For an environment of type `self_hosted`, prebuilt self-hosted workers drive the environment. They come with `ant beta:worker` CLI flags, environment variables, filesystem paths and SDK helper options.

The hand-written loop addresses a real duty: in sessions with `self_hosted` environments only, the integration is responsible for providing `agent_toolset` results through `user.tool_result` events. The SDK helpers and the CLI do that automatically, so the studio can run a prebuilt worker rather than send those events itself.